Catching up on the books in Claude means categorizing transactions, matching them with invoices and bills, and reconciling accounts with bank statements. According to the Claude changelog of December 7, 2026, the tool for all three jobs is the new Intuit QuickBooks plugin, which takes the place of the retiring QuickBooks connector.